**Playing the customer yourself**

The way to confirm that charges land on the paying side, rather than the developer's, is to act out both roles. The developer uses another Claude organization of their own that pays Anthropic directly (invoiced, or holding credit able to pay for these requests). A person with the Admin or Billing role there is put on the OAuth app's **Test users** list and approves the link. In Linked billing, a Claude API beta, that second organization is called the test customer.